# Claude Opus 4.5: A Profile of a Deprecated Model

Claude Opus 4.5 was released on November 24, 2025, and was marked deprecated on November 23, 2026. A deprecated model still answers requests, but it is no longer recommended and it has a retirement date. For Claude Opus 4.5 that date is January 22, 2027. The recommended replacement is Claude Opus 5.6, the current Opus model.

On the Claude API, a request can name the model in two ways. The model ID is `claude-opus-4-5-20251101`, and the shorter alias is `claude-opus-4-5`.

Two limits govern the size of a job. The context window of Claude Opus 4.5 holds 200K tokens, which is roughly 150k words, and its maximum output is 64K tokens. The current lineup is larger on both counts. Claude Fable 5.2, Claude Opus 5.6, Claude Sonnet 5.6 and Claude Haiku 5.5 each offer 1M tokens of context and 128K tokens of output on the synchronous Messages API. Measured in tokens, that is five times the context and twice the output.

Claude Opus 4.5 takes text and images as input and produces text. A developer can send it a screenshot together with a written question, and the reply is text.

Two dates describe what the model knows. The reliable knowledge cutoff is the date through which a model's knowledge is most extensive and reliable, and for Claude Opus 4.5 it is May 2025. The training data cutoff is a separate and later date, August 2025. An application that needs to judge how current the answers of Claude Opus 4.5 are likely to be should reason from May 2025.